**Reference: memory store log messages on self-hosted Managed Agents workers**

A self-hosted worker for Claude Managed Agents (beta) mounts a session's memory stores when it claims the session. Three log messages explain why a mount can fail.

**`the work item carried no sessions token`** (Go: `ErrSessionMemoryNoToken`). Each work item has a per-session `secret` (`Secret` in C# and Go), and the worker did not receive it, so the item fails. Two causes are possible: your code did not pass it along, or your organization does not have memory stores on self-hosted sandboxes enabled. Forward the secret. Contact support if polling and session execution share one process and the message persists.

**`something already exists at the memory store's path`.** The path is occupied, either by a different session on the same filesystem or by a directory remaining from a worker that was killed before teardown. Find out whether a worker is still running a session on that path. Do not touch a directory in active use, since its worker deletes it when done with the session. Otherwise remove the directory that the log names; edits inside it that never synced are lost.

**`cannot create the memory store's folder`** with **`the worker host must make this mount path writable`.** The worker's user lacks the ability to make directories in `/mnt/memory`. Create that directory and `chown` it to the user. macOS has separate host preparation steps.

A session left `idle` by any of these resumes the same way. Correct the cause on the host, then send `user.interrupt`: the work is queued again and the next claiming worker retries the mount.